**Tracing the growth of a memory store**

Finding out what is making a Claude Managed Agents memory store (beta) grow is simpler when write access is limited to sessions that contribute memories. A session that merely looks things up in shared reference material has no use for write permission and can attach the store as `read_only`. The setting to hold back from such sessions, and to grant to those that add memories, is `read_write`.